**Troubleshooting: the Claude Files API rejects an upload**

The Files API lets you upload a file with `POST /v1/files` and reuse it by `file_id`. When an upload fails, the status code narrows down the cause.

**Status 413: file too large.** Each file may be at most 500 MB, and anything above that limit is refused with a 413. A 600 MB dataset, for instance, cannot be uploaded as one file.

**Status 400: invalid file name.** A name must be between 1 and 255 characters long. It may not contain any of these characters:

`<` `>` `:` `"` `|` `?` `*` `\` `/`

Unicode characters 0–31 are forbidden as well. A name such as `reports/q3.pdf` fails because of the slash, and `log 10:30.txt` fails because of the colon. Renaming them to `q3.pdf` and `log-1030.txt` satisfies the rule.

**Status 400: storage limit exceeded.** Total storage is capped at 1 TB for each organization. Once the organization reaches that amount, the error is a 400, which differs from the 413 used for a single oversized file. Remove unneeded files with `DELETE /v1/files/{file_id}`, keeping in mind that deleted files cannot be recovered.

**Bulk retries and cleanups.** Uploading, listing, reading metadata, downloading and deleting cost nothing, so retrying a corrected upload adds no charge. Billing applies when file content is used in a Messages request, where it is priced as input tokens. Throughput is limited, however: file-related API calls are held to approximately 500 requests per minute. Pace a large cleanup script accordingly, or write to sales@anthropic.com to request a higher limit.